**Question from a build maintainer:** Our dependency report for a Java app that calls the Claude API lists OkHttp, and nobody here asked for it. Which Anthropic artifact is responsible, and why isn't the SDK just one jar?

**Answer:** OkHttp arrives through `anthropic-java-client-okhttp`, one of three artifacts that make up the Anthropic Java SDK. The core logic lives in `anthropic-java-core`, which has no OkHttp dependency. The third, `anthropic-java`, contains no logic at all: it depends on the other two and exposes their APIs, so declaring it brings in both. The split exists so that you can replace the SDK's default HTTP client without carrying dependencies you don't need. A project that supplies its own HTTP client depends on `anthropic-java-core` in place of `anthropic-java`.